`APIKey` is the object that the Claude API's Update API Key endpoint (`POST /v1/organizations/api_keys/{api_key_id}`) returns when a call succeeds with HTTP status 200. The example response contains eleven top-level fields: `id`, `created_at`, `created_by`, `expires_at`, `key_type`, `name`, `partial_key_hint`, `principal`, `scope`, `status` and `type`. In that example, `type` has the value `"api_key"`.